Clangd LSP, the Claude Code plugin that integrates the official LLVM/Clang language server clangd, supports all common C and C++ file extensions, according to its marketplace listing. The extensions named there are `.c`, `.h`, `.cpp`, `.cc`, `.cxx`, `.hpp` and `.hxx`. The listing introduces these seven with the word "including", so it presents them as examples of the common extensions that are supported.